**Q: I assumed I'd have to write out the Excel formula syntax myself before asking Claude's API for a budget sheet. Is that right?**

You don't need to. The Anthropic-managed `xlsx` skill, a beta feature loaded through the `container` parameter of `client.beta.messages.create()` in the Python SDK with the code execution tool, takes care of Excel-specific formulas and formatting. Your job is to describe the spreadsheet in ordinary language. In the Claude Cookbook tutorial "Introduction to Claude Skills" (October 14, 2025), a monthly budget prompt listed income items such as "Salary: $5,000" and expenses such as "Rent: $1,500", then ended with:

```text
Include:
1. Formulas to calculate total income and total expenses
2. A formula for net savings (income - expenses)
3. Format currency values properly
4. Add a simple column chart showing income vs expenses
5. Use professional formatting with headers
```